Four metrics are tracked from one week to the next in the morning report of Anthropic's Claude for Manufacturing plugin: output against plan, OEE split into availability, performance and quality, downtime minutes, and scrap dollars. A reader sees four things for every mover, namely which metric moved, its value last week, its value this week and the change between them. An empty comparison is never shown, so a run with no earlier production day leaves the movers out. The skill that sets these rules is `daily-production-report`.